# Troubleshooting: the data download when closing a personal Claude account

Members of a Claude Team or Enterprise organization can close a personal account on the same email address by choosing "Start fresh" under Settings > Account > Close your personal account in their organization account. That choice moves nothing into the organization and can't be undone. A step in the process usually offers "Download your data." The entries below cover problems with that download.

**I chose "Download your data" and no file appeared.**
The copy isn't handed over on the screen. Anthropic emails a download link, and the email comes after the personal account has closed.

**The link worked once and then stopped, or I opened it two days later.**
The link has a 24-hour life and may be good for only a single use, so the file should be downloaded as soon as the email arrives.

**The link has expired or won't open.**
Contact Support. In some cases an Owner of your organization has to reach out on your behalf.

**My uploaded files aren't in the download.**
This is expected. The copy holds chats, projects, and memory. The original files you uploaded to Claude are left out, and the closed account's data will be deleted per Anthropic's data retention practices. If you haven't closed the account yet, make sure you have those originals somewhere else first.

**"Download your data" isn't on the screen at all.**
Its absence means that a download isn't available for your account. Continuing with "Start fresh" would still close the personal account and delete its data, so save what you want to keep before you click "Delete account."